For work with employee records and HR datasets, Claude has tools named `get-employees-directory`, `get-employee` and `get-employee-table-data`, along with `get-fields-from-dataset-v1-2`, `get-field-options-v1-2` and `get-data-from-dataset-v2`. Two of these carry the hyphenated suffix `v1-2` and one carries `v2`. They belong to the tool list published with the BambooHR listing in the Claude marketplace.